**Briefing for team leads: who owns what in a shared agent**

Large organizations often have many teams contributing to one agent. In "Building agents: When to fold subagents into your main agent loop", published October 22, 2026, Anthropic describes a division of ownership for a single agent loop, where one model handles the work in one context window.

**Central team.** One small central team owns the system prompt and end-to-end quality. It vets new skills, tools and evals before they ship.

**Individual teams.** Their ownership shifts from whole agents to skills and tools. The agent retrieves domain reasoning from knowledge bases, skills and MCP tools.

**Evals.** The structure Anthropic has seen work mirrors this split. The central team owns one shared end-to-end set, and each skill ships with a smaller eval set from the team that owns it. Creating an eval set is the first step of a migration away from subagents, and Anthropic says even 10 golden examples are enough to start. Task-completion evals can be complex where internal systems are difficult to replay and user engagement is difficult to simulate. An approach that has worked inside Anthropic is recording timestamps on important events, which can be replayed later as targeted evals.

**Skill upkeep.** Skills capture how a team does work: the steps, rules and judgment calls once held in a specialist subagent's prompt. Anthropic's approach is to return maintenance to the people writing the skills. To prevent skill sprawl, DRIs on each team can own their skills and make sure they are well crafted, distinct, and shipped with appropriate evals. Two commands help. `/skill-doctor` shows what each skill in the library costs and how often it is actually used, so dead weight can be deleted. `/skill-creator` authors new skills and audits existing ones.